Giving a skill in your codebase the same name as one already attached to the agent will not override the attached one. Say both are called `report-format`: the first comes from the agent's `skills` array, the second from `.claude/skills/report-format/` in a GitHub repository mounted on a cloud sandbox session. Claude Managed Agents (beta) announces the two separately, each with its own path, and the agent can use either. Same-named skills from two different mounted repositories are handled identically, so a name collision removes nothing.